**What URL do I give Zoom for the event subscription when my app is built on Rivet? Just my server's base address?**

The base address alone isn't enough. The Zoom plugin's Rivet getting-started pattern, in Anthropic's knowledge-work-plugins repository, lists the wiring required in the Zoom Marketplace, and one item is to add the endpoint URL to the event subscription with a `/zoom/events` suffix. Whatever address your Rivet server is reachable at, the URL you enter for the subscription must end in `/zoom/events`. In that example, the webhook event the Team Chat client handles is `chat_message.sent`.